Sybill, a plugin in the Claude marketplace, lets users ask anything about their sales conversations, deals and pipeline once it is connected to Claude, according to its listing. The listing names four kinds of material that ground the answers: real call transcripts, AI-generated summaries, MEDDIC scores and data from the CRM (customer relationship management system). MEDDIC is a method for qualifying sales deals.